**Q: No risk memo on hand. What will the litigation-legal interview ask me about risk?**

Without a shared risk-calibration document, Pillar 1 (Risk calibration) of the in-house path in the `/cold-start-interview` skill (litigation-legal plugin, anthropics/claude-for-legal) walks through six topics, each with a suggested time:

1. Risk appetite (2 min)
2. Severity × likelihood (3–5 min)
3. Materiality thresholds (2–3 min)
4. Settlement authority (1–2 min)
5. Plain-English escalation (1 min)
6. Insurance profile (1–2 min)

The pillar closes with an offer. If you didn't upload a risk-calibration memo, Claude is told to ask whether you want your risk calibration and authority ladder written up as a standalone memo that you can share and maintain.